**Troubleshooting: a `400` from the Claude API that mentions `anthropic-beta`**

*Symptom.* A request that opts into an experimental feature through the `anthropic-beta` header fails with HTTP status `400`. For an invalid name, the body looks like this:

```json
{
  "type": "error",
  "error": {
    "type": "invalid_request_error",
    "message": "Unexpected value(s) `invalid-beta-name` for the `anthropic-beta` header. Please consult our documentation at platform.claude.com/docs or try again without the header."
  },
  "request_id": "req_011CcnGfC9fELffo2EALu4Wd"
}
```

*Reading the body.* The outer `type` is `"error"`. The nested `error` object holds two fields: its own `type`, here `invalid_request_error`, and a `message`. The `request_id` sits at the top level beside `error`, not inside it. The message quotes the rejected value in backticks, which shows what the API refused.

*Cause 1: the name is invalid.* Compare the quoted value with the name in the feature's documentation, character by character. The two have to match exactly, including any date at the end.

*Cause 2: your organization lacks access.* The Claude API also answers `400` when the beta is one your organization doesn't have access to. If the spelling checks out and the status is still `400`, missing access is a possible explanation.

*Next moves.* The message itself suggests trying again without the header. For updates to the beta feature, check the release notes. When the failure affects production, contact Anthropic support at https://support.claude.com/.